**Q: `getContextUsage()` lists agents and skills with token counts. How do I tell which plugin each one belongs to? One of mine ends in `@inline`, which isn't a marketplace I know.**

Read `pluginId`. In the TypeScript Agent SDK (v0.3.304 or later), entries in `agents` and in `skills.skillFrontmatter` carry this field, an ID in the form `name@marketplace` that names the plugin the entry comes from. An agent or skill that doesn't come from a plugin has no `pluginId`.

The `@inline` suffix is expected. When a plugin didn't come from a marketplace, the part after `@` names its origin instead, and `inline` marks a plugin you loaded through the `plugins` option.